A Claude Admin API response whose `type` is `user_deleted` confirms that a member was removed from a Claude Enterprise organization. Apart from that type, the body carries only the ID of the person removed:

```json
{
  "type": "user_deleted",
  "id": "user_01AbCdEfGhIjKlMnOpQrSt"
}
```

This body comes from `DELETE /v1/organizations/users/{user_id}`, which requires the `write:members` scope, excludes administrative-role holders, and returns 400 under SCIM-managed membership. The Python SDK method that produces it is `remove` on `client.organization.users`:

```python
import anthropic

client = anthropic.Anthropic()

result = client.organization.users.remove("user_01AbCdEfGhIjKlMnOpQrSt")
```